**Our admin mentioned automatic cleanup of old chats in Claude Desktop. Will my Cowork project vanish if I leave it alone for a while?**

The project stays, but its conversations can go. An organization that deploys Claude Desktop with its own model provider can set a period after which the app deletes old chats and tasks. For a Cowork project, the chats and tasks remain until nobody has used the project for that long. Claude Desktop then deletes them, along with the files that Claude saved in them outside your folders. The project itself is kept, with its other files, instructions and memory. A reminder still to come, or a scheduled task that is on, holds off the deletion, though the scheduled task doesn't if your organization has turned scheduled tasks off.